**Reading the response to a bucket registration, field by field**

With customer-owned storage, a feature of Enterprise Frontier Safeguards (EFS, in beta), a workspace's Sealed Safety Data is kept in a bucket in your own cloud account. When the bucket is on Amazon S3 and you script the setup, you name it to Anthropic by registering it through the Admin API. In the Python SDK the method is `client.beta.organization.external_storage.create(...)`, called with a `display_name` and a `provider_config`. A successful registration returns an object like this one:

```json
{
  "type": "external_storage",
  "id": "estrg_01SDCCSbTxrXDpWc1phhtcfK",
  "display_name": "Claude retention",
  "provider_config": {
    "type": "aws",
    "account_id": "111122223333",
    "bucket_name": "acme-claude-retention",
    "region": "us-east-1"
  },
  "status": {
    "type": "pending_configuration"
  },
  "setup_template_version": null,
  "created_at": "2026-10-08T17:00:00Z",
  "updated_at": "2026-10-08T17:00:00Z"
}
```

The `type` names the object: an External Storage. That term means the record Anthropic holds about your bucket, which is a different thing from the bucket in AWS.

The `id` is the value to store. It carries the `estrg_` prefix, and the setup steps that follow need it. Python exposes it as `storage.id` when the result of the call is assigned to `storage`.

Both `display_name` and `provider_config` repeat what the request sent, so they are a quick way to confirm what went on record.

A fresh registration reports `pending_configuration` under `status.type` (in Python, `storage.status.type`) and `null` for `setup_template_version`. The two timestamps, `created_at` and `updated_at`, close the object.

Nothing in this response proves that a bucket exists in AWS, because registering ahead of creating the bucket is allowed. The Claude Console takes the registered details and uses them to fill in your setup file, which you still have to get from the Console even when the rest of the work goes through the API.